An HR business partner at a logistics company has a dismissal planned for Friday and wants to know which local rules must be settled before the plan is final. The termination-review skill, part of the employment-legal plugin in Anthropic's claude-for-legal repository, handles this in Step 3. It tells Claude to research four areas for the jurisdiction where the employee works: final-pay timing, payout of accrued paid time off (PTO), notices required at termination, and mass-layoff or plant-closing notices. The research comes before the plan is finalized. Claude must cite primary sources and verify that each rule is current. The skill does not store or state these rules itself; each one is researched and cited at the time of the review, and the result is a draft for attorney review.